**How to build and research a prospect list with the Enginy plugin for Claude**

Enginy's listing in the Claude marketplace (claude.com/marketplace/plugins/enginy) presents the plugin as a way to find B2B prospects by hiring signals, enrich contacts and preview personalized campaigns. Two of its skills deal with prospect lists: build-targeted-lead-list and ai-research-builder. The steps below show one way to combine them.

1. **Choose what to look for.** The build-targeted-lead-list skill finds prospects by role, industry, location or buying signal.
2. **Choose where to look.** The skill can search existing records, or it can preview AI Finder matches.
3. **Read the estimate before importing.** On the AI Finder route, the matches and the estimated credits are previewed before a list is imported. The listing states the same for the plugin as a whole: credit estimates can be seen before import.
4. **Pick one research question.** The ai-research-builder skill researches every company on a list with a single question.
5. **Create a field and test it.** That skill creates and tests AI Research fields or AI variables. These can classify accounts, score how well a prospect fits, or save facts for personalization.
6. **Follow the listing's instruction for cold email.** It reads: "Include an unsubscribe option in every cold email and honor opt-outs."
7. **Watch the responses.** According to the listing, Enginy tracks replies after a campaign launches.